# Pre-launch checklist: an allowlisted MCP server on Microsoft Foundry

Use this list before shipping an application that calls Claude on Microsoft Foundry with the MCP connector, which gives Claude access to tools on a remote Model Context Protocol (MCP) server. The sample application looks up warehouse stock with two tools.

- [ ] **The application uses the Messages API.** On Foundry the connector is available through that API, in beta, for all models. Managed Agents is not listed for the connector on this platform.
- [ ] **The beta header is one that Foundry lists.** Send `mcp-client-2026-11-21` or `mcp-client-2025-11-20`.
- [ ] **No `allowed_tools` array remains.** `tool_configuration.allowed_tools` belongs to the deprecated `mcp-client-2025-04-04` version. Every name that it held now becomes a key in `configs` with `"enabled": true`.
- [ ] **The default is off.** An allowlist is an MCPToolset (an object of type `mcp_toolset` in the `tools` array) that pairs `default_config.enabled: false` with those enabled entries.

```json
{
  "mcp_servers": [
    {"type": "url", "url": "https://stock.example.com/sse", "name": "stock"}
  ],
  "tools": [
    {
      "type": "mcp_toolset",
      "mcp_server_name": "stock",
      "default_config": {"enabled": false},
      "configs": {
        "get_quantity": {"enabled": true},
        "list_warehouses": {"enabled": true}
      }
    }
  ]
}
```

- [ ] **The team knows the data handling terms.** Requests to `/v1/messages` that include `mcp_servers` are eligible for neither zero data retention (ZDR) nor HIPAA. Anthropic's standard retention policy governs the data exchanged with the server, including tool definitions and execution results.